When a client drops its connection before a reply has begun, no warning is logged as of Claude Code 2.1.334. An outage of Postgres or of an upstream still produces warnings, but fewer of them than before. For a subset of refused requests, the audit row now records which model was involved. All three changes apply to the logs of the Claude apps gateway.